Two modules in a music-theory tutor both try to make prompts reusable. A shared client wrapper sets a request-wide option, and a lesson builder tags the final block of each prompt. Some lessons work normally, while others fail with a 400 error.

On the Claude Messages API, the wrapper's top-level `cache_control` is automatic caching and the builder's block-level one is an explicit breakpoint. When the last block carries its own marker, the two TTLs (cache lifetimes) decide the result. If they match, automatic caching is a no-op. If they differ, the API returns a 400 error.

The failing lessons pair the 5-minute default at the top level, `{"type": "ephemeral"}`, with `{"type": "ephemeral", "ttl": "1h"}` on the last block. Giving both the same TTL, or dropping one marker, resolves the clash. Amazon Bedrock (`bedrock-runtime`) returns a 400 error for any top-level `cache_control`.